# A feature's life in a write-spec PRD, from kickoff to review

Several sections of a product requirements document (PRD) produced by the write-spec skill, part of Anthropic's product-management plugin, attach to particular moments in a feature's life.

**Before work starts.** Blocking questions have to be answered now. The PRD's Open Questions section separates these from non-blocking questions, and Claude tags every question with the party who should answer it: engineering, design, legal, data or a stakeholder.

**During implementation.** Non-blocking questions can be resolved in this period. The Timeline Considerations section also bears on it, since it records hard deadlines such as contractual commitments, events and compliance dates, dependencies on other teams' work or releases, and a suggested phasing when one release cannot hold the whole feature.

**Days to weeks after launch.** Leading indicators, the metrics that change quickly, start to move. The skill lists adoption rate, activation rate, task completion rate, time to complete, error rate and feature usage frequency.

**Weeks to months after launch.** Lagging indicators develop over this longer span: retention impact, revenue impact, change in NPS or satisfaction, reduction in support tickets and competitive win rate.

**At each evaluation point.** The PRD states in advance when results will be judged, for instance 1 week, 1 month or 1 quarter post-launch. Results are compared against targets that the skill wants to be specific, as in "50% adoption within 30 days" and not "high adoption". Each target rests on comparable features, industry benchmarks or explicit hypotheses, comes with both a "success" threshold and a "stretch" target, and names its measurement method: the tool, the query and the time window.